An infrastructure engineer needs to contribute a fix to another team's system, written in code he has never read, and he expects to lose a week just finding his way around. Spotify's Niklas Gustavsson spoke about this kind of barrier in his Office Hours interview with Boris Cherny, creator of Claude Code at Anthropic. Gustavsson, Chief Architect and VP of Engineering, said that working with AI coding agents had two effects for him. He was more productive, meaning he could bring more value from the work he does, and he could solve problems that he "really couldn't solve before." His example matches the engineer's situation: "I can jump into code bases that would have taken me days or weeks to get into before and be contributing things that I just could not do before." He added that the experience would look different for different people.